**Q: The agent image for the re:Invent 2025 Long-Horizon Coding Agent demo gets built for amd64, right?**

A: No, the target is ARM. The deployment checklist in the demo's LEARNINGS.md (GitHub repository anthropics/riv2025-long-horizon-coding-agent-demo, now archived) builds the agent's Docker image for the `linux/arm64` platform and says so explicitly with the `--platform linux/arm64` flag of `docker build`:

```bash
docker build --platform linux/arm64 -t <ECR_URI>:latest .
```

`<ECR_URI>` stands for your ECR repository URI, which comes from `make show-config`. In the checklist, this build step sits between logging in to ECR and pushing the result with `docker push <ECR_URI>:latest`.